**Q: So I ask the research analyst in the Chat SDK × Claude Managed Agents quickstart for a brief, it says it's on it, and then a while later the browser just shows a network error. Is all that research gone?**

No. The turn finished server-side in the Managed Agents session, and reopening the chat from the sidebar shows it.

An acknowledgment followed by a network error instead of the brief usually means something between the browser and the server reaped the long-lived response. The quickstart's `/api/chat` route holds its response open for the whole research turn, minutes at a time, and a reverse proxy or load balancer can cut a quiet response at its own timeout. Either hit the server directly or raise the proxy's idle timeout.